**Why do `ant` examples write `<<'YAML'` with quote marks? Beginner here, and the whole construct is unfamiliar.**

That construct is a heredoc, a shell feature that passes the following lines to a command's standard input. The `ant` CLI for the Claude API reads them as the request body, which suits a system prompt of several lines. Quoting the delimiter disables variable expansion inside the body.

```bash
ant beta:agents create <<'YAML'
name: Research Agent
model: claude-opus-5-6
system: |
  You are a research assistant. Cite sources for every claim.
tools:
  - type: agent_toolset_20260401
YAML
```

The `system: |` block holds the prompt, and `tools:` is a list with one entry here. Agents are in beta, so the command uses the `beta:` prefix, which sends the matching `anthropic-beta` header for you.